A dishwasher manufacturer's help widget has to explain things in full sentences: how to clear a filter, what a blinking light means. A list of IDs wouldn't help an owner, yet the developer wants the widget to be a non-promptable offering on Claude Platform, which requires limits that the product enforces.

For a product that replies in sentences, the output guardrail is to use sources you control. It has two steps. First, have Claude answer only from your own content, here the manufacturer's manuals and troubleshooting articles. Second, check each reply against that content with citations, the Claude API feature used for this verification, before you display it.

Order matters: the check comes before the owner sees the text, and it covers every reply. Citations can't be combined with structured outputs in one request, so the requests that use citations leave structured outputs off.